**Continue threads automatically when usage limits reset**

**Continue threads automatically when usage limits reset** is a setting in **Project settings > General** of a Claude Code project. By default, a thread (one task's session) or the project conversation that stops at your plan's five-hour or weekly limit waits and resumes by itself at the reset. Turn the setting off before the reset to prevent that. It covers the whole project. While it's off, a message sent to the thread or conversation after the reset gets it going again. Projects are in public beta on Pro, Max, Ultra, Team, and Enterprise plans.